**Q: Can I see a new proxy destination's TLS setup from the audit log? Both directions, server check and client cert.**

Yes, two fields on the Compliance API's `ccr_agent_proxy_destination_created` activity cover it. A destination is a server to which an agent proxy rule can send a session's allowed outbound requests.

For the server side, read `custom_ca_configured`. This boolean says whether a certificate authority bundle is configured on the destination for checking its server certificate.

For the client side, read `client_tls_credential_id`. It holds the ID of the managed credential, such as "apc_01HX...", that is presented as the client certificate when connecting to the destination. The field is optional and nullable, and it is unset when no client certificate is presented.